# `handleRTMSStarted` in the Zoom plugin's manual RTMS example

`handleRTMSStarted` runs when an RTMS started webhook reaches the Zoom plugin's manual WebSocket example (anthropics/knowledge-work-plugins). It receives `payload.object`, reads `rtms_stream_id` and `server_urls` from it, and opens the signaling WebSocket, the RTMS control connection, at `server_urls`. A stream ID already present in the `activeSessions` map is ignored, which prevents duplicate connections.

```javascript
function handleRTMSStarted(payload) {
  const { rtms_stream_id, server_urls } = payload;
  const idValue = payload.meeting_uuid || payload.session_id;
  if (activeSessions.has(rtms_stream_id)) {
    console.log('Already connected to this stream, ignoring');
    return;
  }
  activeSessions.set(rtms_stream_id, {
    idValue: idValue,
    startTime: Date.now()
  });
  connectToSignaling(idValue, rtms_stream_id, server_urls);
}
```